# Reading versus creating in Vuetify MCP: a comparison

Vuetify MCP, listed on the Claude marketplace as "Official Vuetify docs, APIs, and bins for AI agents," is the Vuetify ecosystem's official hosted server for the Model Context Protocol (MCP). It treats two kinds of work differently when it comes to signing in.

| | Consulting public documentation | Creating or updating shared items |
|---|---|---|
| What is involved | Public documentation tools | Vuetify Bins, Playground demos, vtfy.link short URLs |
| Account requirement | No account is needed | Vuetify One OAuth is used |
| Pasted API key | Not applicable, since no account is needed | Not the method; OAuth is used instead |

## The documentation side

Three tools in this group carry `by_version` in their names: `get_component_api_by_version`, `get_directive_api_by_version` and `get_release_notes_by_version`. Guides are covered by `get_installation_guide`, `get_feature_guide` and `get_feature_guides`. The group also contains `get_frequently_asked_questions` and `get_exposed_exports`.

## The bins, links and playgrounds side

Each of the three item types has a creation tool: `create_vuetify_bin`, `create_vuetify_link` and `create_vuetify_playground`. Each also has a tool whose name begins with `get_all`: `get_all_bins`, `get_all_links` and `get_all_playgrounds`. Bins and playgrounds additionally have the singular tools `get_bin` and `get_playground`. A further tool, `create_bug_report`, appears in the server's tool list as well.

In practice, an agent with no Vuetify account can look up a component's API through Vuetify MCP. The same agent goes through Vuetify One OAuth once it needs to create a Playground demo or update a Bin.